**Aren't tools in the Claude API only for when I have a real function to execute? I just want JSON back in a certain shape.**

They cover both cases. Running client-side tools and functions is one use of the `tools` parameter in the Claude Messages API, but tools also apply more generally whenever you want the model to produce a particular JSON structure of output. Each tool definition has an `input_schema`, a JSON schema describing the `input` that the model writes into a `tool_use` content block. If you define that schema to match the structure you're after, the `input` of the returned block is the JSON you wanted. Sending a `tool_result` block back afterward is optional.